**The `diff` mod in Claude Code: what it shows and how it stays current**

In Claude Code, a mod is a plugin whose behaviour lives in a hooks module. The `diff` mod is built in, and its code is published in the anthropics/claude-code repository under `mods/diff`. It supplies the `/diff` command, which opens a pane beside the transcript listing the session's uncommitted changes: one row for each changed file, with every file's hunks (its blocks of changed lines) underneath. Running `/diff` again closes the pane. Each toggle is recorded in the transcript as `Diff panel shown` or `Diff panel hidden`.

How quickly the command responds depends on the layout. Once the pane has been docked for the first time, and until the session ends, `/diff` acts immediately even while Claude is working, and the transcript line appears when the turn finishes. Without the fullscreen layout, `/diff` waits for the turn to end. A pane docked in a terminal prints `/diff to close` in its header when there is room and the prompt has the keyboard.

Claude's edits and shell commands each cause the pane to refresh. An open pane also polls the repository's HEAD, so a commit or checkout made somewhere else appears too.

Systems other than git have their own poll. When a mod's `vcs.detect` hook names such a system and a `vcs.diff` hook answers for it, the pane builds its rows from a stat-only answer and fetches hunks by path. While it shows, it asks for the copy's `revision` every 30 seconds and after each turn. An `unknown` answer appears as `Diff unavailable` with its reason, and invisible characters are removed from the answer's names, label and reason. If no hook answers, the pane looks for git.